A staff engineer inherits a large, old codebase and spots three different libraries for making web requests. She has one free hour and wants to use it to reduce risk. Anthropic's guide "Zero Trust for AI Agents" notes that most large codebases accumulate multiple libraries doing the same job, such as several HTTP clients or several JSON parsers, and that each adds attack surface for no functional gain. It suggests a one-hour dependency-tree audit. The method is to point a frontier model at the lockfile, the file recording the project's installed dependencies, and ask it two things: which dependencies overlap, and what migration would look like. The guide says this audit often surfaces consolidation worth doing.